**Q: I accidentally put a URL in `CLOUD_ML_REGION`. Which region does Claude Code use when the value is malformed?**

It uses `us-east5`. On Google Cloud's Agent Platform (formerly Vertex AI), Claude Code treats a region value as unset when it isn't shaped like a region or location name, for instance when it contains a slash, a dot, or a space. The fallback depends on the variable:

- `CLOUD_ML_REGION`, the general region setting, falls back to `us-east5`.
- A `VERTEX_REGION_CLAUDE_*` variable, which overrides the region for one model, first falls back to the variable named in its row of the environment variables reference, if there is one, and then to `CLOUD_ML_REGION`.

Use a plain name such as `global`, `eu`, or `us-east5`.